Express authorization from Anthropic is the only way to get Claude Fable 5.2 under one particular retention arrangement. The model, identified as `claude-fable-5-2` on the Claude API, requires that data be retained for 30 days. The arrangement under which it is otherwise unavailable is legacy zero data retention, abbreviated Legacy ZDR.